No technical background was required for a live session that Anthropic planned for Dec 17, 2026. The intended attendees were people with a lot on their plate who wanted to make room for their best work. The session was to introduce an app in which Claude comes to the user first as a proactive agent, and its title was "Meet Claude Duet: Your Proactive Agent for Work."